**Connector reference card: where invoice-chase finds overdue invoices**

This card covers the invoice-chase skill in Anthropic's Small Business plugin (GitHub repository anthropics/knowledge-work-plugins). AR stands for accounts receivable, the money customers owe. The skill can read AR data from MYOB, NetSuite, QuickBooks, Xero, Zoho Books, PayPal, Stripe and Airwallex.

**Choosing a ledger.** Ledgers are peers, and the connected one is the AR source. With two connected, Claude is instructed to ask which one holds the invoices and to name it.

| System | What it supplies |
|---|---|
| NetSuite | AR aging, via reports and SuiteQL |
| QuickBooks | AR aging report: invoice dates, due dates, days outstanding |
| Xero | Aged receivables by contact with invoice detail, from `get_aged_receivables` |
| PayPal | Invoices and settlement timing |
| Stripe | Overdue invoices and failed subscription charges; pulled whenever Stripe is connected |

**Zoho Books in detail.** Two calls do the work:

| Call | Filter | Result |
|---|---|---|
| `list_invoices` | `status=overdue`, sorted by `due_date` | Overdue invoice rows |
| `list_contacts` | `filter_by=Invoice.OverDue` | The total per customer |

Every invoice row carries `due_days`, `balance`, `customer_name` and `email`. It also shows the reminder history in `reminders_sent` and `last_reminder_sent_date`, and it includes the hosted `invoice_url`, which the skill puts in the reminder. Zoho Books has no send-reminder tool, so its reminders route to the mail connector or come back to the owner as copy.